The exam-forecast skill in Anthropic's claude-for-legal law-student plugin depends on having past exams to analyze, and it names the case where it does not work. If the professor is new and no past exams are available, the skill cannot forecast. It directs Claude to say so and to fall back to a syllabus-based answer only, of the form "these are the subjects covered".